**So, I want quick no-reasoning replies from Claude Opus 5 in my C# tool. I just leave `Thinking` unset, like before?**

That worked on Opus 4.8 and Opus 4.7, where omitting `Thinking` meant no thinking. Claude Opus 5 reverses the default: a `MessageCreateParams` without `Thinking` runs adaptive thinking, exactly as if you had sent `ThinkingConfigAdaptive`. In adaptive mode Claude decides when and how much to think.

To turn thinking off on Claude Opus 5 with the Anthropic C# SDK, send `ThinkingConfigDisabled` explicitly and watch the effort level (`OutputConfig.Effort`). The model accepts `ThinkingConfigDisabled` only at effort `high` or lower. Combining it with `xhigh` or `max` returns a 400. Since `high` is the default effort on Claude Opus 5, leaving effort unset stays within the accepted range.